Customers of a ferry-booking chat rarely dawdle: roughly 2 turns in 100 arrive after someone has gone hunting for a license plate number. The developer, building on Claude Fable 5.1, needs a cutoff for when longer storage of the timetable starts paying off.

Prompt caching on the Claude API keeps a repeated prefix for 5 minutes or, at a higher write price, 1 hour. Anthropic's test on Claude Fable 5.1, run August 23 and 26, 2026, placed the break-even between the two at 3.1% of turns paused. At 2%, the ferry chat falls on the 5-minute side, and a share such as 10% falls on the 1-hour side.

The number came from a 20-issue triage job with `max_tokens` at 4,096, priced from each response's `usage` fields at list prices. The developer can price the app's own sessions from `usage` the same way.